**Side by side: one summary request, cached two ways (Claude API, TypeScript SDK)**

Prompt caching lets repeated Claude API requests reuse an identical beginning, called the prefix. The two calls below ask `claude-opus-5-6` the same question about the same large document and differ in where `cache_control` is written.

*Version A, automatic caching:*

```typescript
const response = await client.messages.create({
  model: "claude-opus-5-6",
  max_tokens: 16000,
  cache_control: { type: "ephemeral" },
  system: "You are an expert on this large document...",
  messages: [{ role: "user", content: "Summarize the key points" }],
});
```

*Version B, manual cache control:*

```typescript
const response = await client.messages.create({
  model: "claude-opus-5-6",
  max_tokens: 16000,
  system: [
    {
      type: "text",
      text: "You are an expert on this large document...",
      cache_control: { type: "ephemeral" },
    },
  ],
  messages: [{ role: "user", content: "Summarize the key points" }],
});
```

| | Version A | Version B |
|---|---|---|
| Position of `cache_control` | Top-level field of the call | On a block in `system` |
| Shape of `system` | Plain string | Array with a text block |
| Block that is cached | The last cacheable block, picked automatically | The block the developer marked |
| Role | Recommended starting point | Fine-grained control |

Version A is the one to write first. It leaves the existing string prompt alone and adds a single field to `client.messages.create`. Version B rewrites the prompt as a `type: "text"` block so that the marker has a specific place to attach. Because B gives no `ttl` (time-to-live), its entry has the default lifetime of 5 minutes.

Neither version escapes the matching rule: a byte that changes anywhere in the prefix invalidates everything after it.